Remove a Telemetry Destination Workspace, the Claude API call at `DELETE /v1/organizations/telemetry_destinations/{destination_id}/workspaces/{workspace_id}`, has opposite effects depending on the kind of workspace list that the destination uses. With an `include` list, taking a workspace off means its spans stop going to the destination. With an `exclude` list, taking a workspace off means its spans start going to the destination. "Remove" therefore describes what happens to the list entry, and the call can turn the flow of spans either off or on.